A developer at a legal software company wants one agent to review several hundred supplier contracts, which is too much for a single conversation. She wonders whether switching to another model would give her a generally available way to fan the work out.

The fitting feature is dynamic workflows in Claude Managed Agents. It lets an agent write a workflow, a program that runs many agents and combines what they return, and then start a workflow run, which is one execution of that program. She turns it on with the `workflows` setting in the agent's `multiagent` block.

Changing models won't change its status. Dynamic workflows are in beta on every model, so `claude-opus-5-6` and `claude-haiku-5-5` both use the feature in beta. Whichever one she picks, her requests need the beta header `managed-agents-2026-04-01`.